For the third year running, a chief compliance officer is preparing a request for more analysts, and she doubts that another round of hiring will end the backlog. Anthropic's financial services guide to building autonomous AI agents supports that doubt. It says regulatory requirements become more intricate every year and that manual compliance processes can't keep up. Fines are the direct cost, but the guide points to a further one: compliance teams spend most of their time on repetitive checks instead of catching sophisticated threats. As regulations evolve, it says, "throwing more people at the problem becomes unsustainable." The guide lists this growing complexity and expense among the hidden costs of manual operations that compound annually, which gives her grounds to examine how her analysts' hours are divided before asking for more of them.